**Gateway set up in the Enterprise Admin Console. What should `/status` in Claude Code look like?**

Two things should be true once a developer who is signed in to your organization runs `/status` in Claude Code. First, the **Anthropic base URL** row shows your gateway's address. Despite its name, that is the row to read when your connection, meaning the provider or gateway on the console's **Connection** page, is a gateway. Second, no row anywhere in the output says that your connection `isn't used`. Check both, not only the address. If that phrase does appear, the **Managed settings (remote)** row names the cause.